A request that Claude Fable 5.2 declines with `stop_reason: "refusal"` can be tried again on a different model. You can write that retry yourself, use the SDK middleware, or use server-side fallback, a beta feature on the Claude API and on Claude Models on Google Cloud (Anthropic managed). Changing models has a prompt-cache cost, and the refund for that cost is called fallback credit.